Changes to `managed-mcp.json`, to Claude Code's managed settings or to Claude Desktop's configuration reach open chats, tasks and local Code sessions through a restart. Claude Desktop v18.19841.1 (2026-12-01) introduced this for third-party (3P) deployments: after such a change, the next message usually restarts Claude Code and continues. A plugin change has the same effect, though for Code that holds only on macOS. A task's background work can end when the restart happens.